Silencing Claude's unprompted comment replies on a single Claude Code artifact (a web page the session published to claude.ai) takes a step that can be hard to reverse. Republishing the page won't bring replies back, and neither will resuming the session at a later time. Asking Claude to pick them up again is possible, though it doesn't work every time. If that's the result you want, run `/tasks` and stop that artifact's watch task. Comment watches exist in Claude Code v2.1.228 and later.